Yusuf books events for a concert hall. He wants to narrow his ticket dashboard to a span of dates, sometimes with only a starting day, and he asks whether rows falling exactly on the chosen dates stay in.

The build-dashboard skill in the data plugin of Anthropic's knowledge-work-plugins repository offers two `<input type="date">` fields, `filter-date-start` and `filter-date-end`. Each calls `dashboard.applyFilters()` on change. Its helper `filterByDateRange(data, dateField, startDate, endDate)` converts values with `new Date()`:

```javascript
function filterByDateRange(data, dateField, startDate, endDate) {
    return data.filter(row => {
        const rowDate = new Date(row[dateField]);
        if (startDate && rowDate < new Date(startDate)) return false;
        if (endDate && rowDate > new Date(endDate)) return false;
        return true;
    });
}
```

Only rows earlier than the start or later than the end are dropped, so a row whose value equals a boundary is kept. An empty bound is ignored, which lets Yusuf leave the end date blank.